**Q: I switched on Developer Mode in Claude Desktop to configure our third-party provider. I'm finished now and would like that menu gone. How do I switch it off?**

You turn it off by editing a file. Go to **Developer → Open Developer Config File**. In the file that opens, find this setting:

```
"allowDevTools": true
```

Change it to:

```
"allowDevTools": false
```

Save the file, then quit and reopen Claude Desktop. Deleting the file works as an alternative to editing it, with the same quit and reopen afterward. The **Developer** menu is gone on the next launch. To bring it back later, choose **Help → Troubleshooting → Enable Developer Mode**, which is available unless the configuration sets `developerModeEnabled` to `false`.